**I work at a fintech and I'm curious whether AI support agents can really close out cases on their own. Has anyone published numbers for financial services?**

Anthropic's guide "Building Effective AI Agents" gives figures for Gradient Labs, a company that builds customer operations agents for financial services. Gradient Labs deployed a customer support agent with Claude that understands customer queries in context and executes standard operating procedures. According to Anthropic, its agents achieved resolution rates of 80-90% and could handle complex workloads with limited human intervention. The wording is "limited," so people were still involved in some of the work. The guide adds that this freed employees to concentrate on relationship building and other strategic work.